A website builder needs Claude to create navigation menus for fifty client sites from one script. Menu items can contain submenus, so the tool's schema refers to itself, and the request is refused.

Programmatic tool calling, where Claude's code calls tools from a code execution container (`code_execution_20260120` or later, with a model such as `claude-opus-5-6`), fails with `Circular $ref detected` when `input_schema` has a reference cycle. Since this tool must be callable from code, the cycle has to go, in one of two ways.

Unrolling writes the nesting out to a fixed depth, say three levels, and uses the innermost level's `description` to explain anything deeper. The alternative swaps the recursive property for a plain object whose `description` spells out the shape:

```json
"submenu": {
  "type": "object",
  "description": "Nested menu: a label, a link, and an optional submenu of the same shape."
}
```

Once the schema is cycle-free, `allowed_callers` can list `code_execution_20260120`.